The signing identity expected on a Claude Enterprise MCP tunnel release is the `publish.yml` workflow at `refs/heads/main` in `anthropics/mcp-gateway` or `anthropics/tunnel` on GitHub. In the cosign signature and provenance checks, this pattern expresses it:

```text
^https://github\.com/anthropics/(mcp-gateway|tunnel)/\.github/workflows/publish\.yml@refs/heads/main$
```

Pass the pattern in single quotes to `--certificate-identity-regexp`, and pass `https://token.actions.githubusercontent.com` to `--certificate-oidc-issuer`. After a change of signing identity, look up the replacement regexp on the MCP tunnel releases page.